A product marketer named Daniel is planning a launch aimed at platform engineers. He wants to learn about target companies and about how developer communities talk about problems like the one his product solves. His team already uses Onfire, the revenue-intelligence connector on the Claude marketplace, and he checks whether it has tools for company facts, intent and community conversation. It does. The Onfire connector for Claude includes six tools in this area:

```
query_intent_signals
get_company_headcount
search_offices
query_company_filings
community_messages_sentiment
search_community_messages
```

Analyzing community sentiment and intent is one of the uses Onfire states for the connector, and Onfire says its external data includes community and event activity as well as real-time buying signals. Daniel notes the six names for his launch research.